**Pulling decisions and open items from one Slack thread**

*I don't care about the whole channel. One long thread has the discussion I need, and I want to know what people agreed on and what's unresolved. What should I type?*

Ask Claude Tag for both things in one message:

```text
@Claude what got decided in this thread, and what's still open?
```

Saying "this thread" confines the work to that one conversation, and a request bounded that way gives you a summary you can check. The question asks for two parts, the decisions and the items still open. Claude reads the thread history, posts progress in the thread, and leaves the recap there. It works in any Slack channel Claude is in and needs no connections.